The team behind a bike-rental booking tool asked Anthropic to review its connector so that new riders could register from inside Claude. A few days later, an engineer edited the OAuth app used by the live server, and the edit sent the app into review. The connector request that had been waiting was no longer open.

This is expected behavior for sign-up from your connector, the beta feature in which Claude shows a **Continue with Claude** dialog box to people adding a connector. When a change to the OAuth app in the Claude Console starts a review of that app, an open connector review request is canceled.

The team can submit a new request once the app's review ends. To avoid a repeat, it can finish app changes first and request the connector review afterward, leaving the app alone while that request is open.